**Keeping the official marketplace from registering itself**

Interactive Claude Code terminal sessions can register the official plugin marketplace automatically. The managed marketplace allowlist and blocklist already gate that step by themselves. An environment variable in the managed `env` block turns it off too, with two caveats: an existing registration stays in place, and after one start with the variable set, auto-registration on that machine doesn't come back when the variable is removed. Set it as `CLAUDE_CODE_DISABLE_OFFICIAL_MARKETPLACE_AUTOINSTALL=1`.